**Claude computer use, Python: how do I route a call to the right function?**

Using `computer_toolset_20260801` on the Claude API. Which field says what action Claude wants?

**Answer:** The `name` of the `tool_use` block. It holds the member name (the individual tool in the toolset, such as `screenshot`, `left_click` or `type`), and the block's `input` holds the arguments. Dispatch on the first and pass along the second:

```python
def handle_computer_action(name, tool_input):
    match name:
        case "screenshot":
            return capture_screenshot()
        case "left_click":
            return click(tool_input.get("coordinate"))
        case "type":
            return type_text(tool_input["text"])
    raise ValueError(f"Unknown or unimplemented member: {name}")
```

Here `capture_screenshot`, `click` and `type_text` are functions you write. Call the handler as `handle_computer_action(block.name, block.input)`. The final `raise` covers unknown members and ones you haven't implemented, and your calling code can catch it and report an error result.